The clinical-trial-protocol skill's FDA clinical protocol template, in Anthropic's anthropics/healthcare repository, asks for succinct but precise definitions of the endpoints that address the primary and secondary objectives. Its examples include specific laboratory tests that define safety or efficacy, clinical assessments of disease status, assessments of psychological characteristics, patient-reported outcomes, behaviors and health outcomes. Writers should include the study visits or time points at which data will be recorded or samples obtained, and describe how endpoints will be adjudicated, if applicable.